The "set goal" button in a meal-kit company's menu-planning tool works most of the time. It fails with a 400 only when the agent is paused for a buyer's approval of an ingredient order.

The button sends `user.define_outcome`, the event for defined outcomes in Claude Managed Agents (beta, header `managed-agents-2026-04-01`). In a session with async tools, the result depends on when the event is sent:

- While the session is `running`, the event waits until the turn ends. An outcome evaluation waits for the end of the turn in the same way.
- At `requires_action`, the event gets a 400 error.

The developer should disable the button, or hold the event, while the session is at `requires_action`. The interface should also avoid implying that a goal sent mid-run takes effect at once.